**Sessions**, found under **Managed Agents** in the Console sidebar, opens the Console session viewer. This viewer lets you inspect and debug a Claude Managed Agents session with no code, so it is the place to look before writing anything that parses the event stream. Access is limited: only Developers and Admins can use it.